**The Freshservice plugin for Claude**

Freshservice appears in the Claude marketplace on claude.com as a plugin for IT service work. Its tagline reads "Manage tickets, assets, changes, and IT requests," and its listing says that users can manage IT service requests, incidents and assets directly from Claude.

The listing names three actions and three kinds of record. Users can browse, create and update, and they can do so for tickets, incidents and service requests held in Freshservice. According to the listing, this work happens without leaving the Claude conversation.

The plugin exposes its functions as tools, which are named operations that appear on the listing page. Five of them concern the service catalog:

- `fetchServiceCatalogCategories`
- `fetchServiceCatalogItems`
- `fetchServiceCatalogItem`
- `fetchServiceCatalogItemSearch`
- `placeRequestServiceCatalogItem`

Four of these five names begin with `fetch` and refer to catalog categories, catalog items in the plural, a single catalog item and an item search. The fifth, `placeRequestServiceCatalogItem`, is the only service catalog tool whose name describes placing a request. It is also the only tool in the whole Freshservice plugin whose name begins with `placeRequest`.